After a website redesign, Kwame, the web developer at a bicycle tour operator, gets a message from marketing: bookings from Bing ads have dropped to zero in the reports, though customers are still booking. He needs to learn whether the tracking broke.

Microsoft Ads Skills by PaidSync.ai, a Claude marketplace plugin, includes a skill named `microsoft-uet-conversion-check` that checks Microsoft Advertising conversion tracking. It looks at whether the UET tag, the tag that this tracking relies on, is installed and recording. It also goes through each conversion goal and checks its type, tracking status, count type, window and revenue setting. Kwame thus gets two levels of inspection from one skill: the tag itself, which the redesign may have disturbed, and the configuration of every individual goal, including the one for bookings.